An internal admin dashboard for a logistics company has a hard-coded list of Claude models that someone updates by hand. The team wants a Python script that asks Amazon Bedrock for the catalog instead.

Boto3, the AWS SDK for Python, provides this through the `bedrock` service client. Calling `list_foundation_models` with `byProvider="anthropic"` returns the Claude models available through Bedrock, each summarized under `modelSummaries`:

```python
import boto3

bedrock = boto3.client(service_name="bedrock")
response = bedrock.list_foundation_models(byProvider="anthropic")

for summary in response["modelSummaries"]:
    print(summary["modelId"])
```

The printed values are base model IDs, not inference profile IDs. A base ID such as `anthropic.claude-opus-5-6` has no routing prefix, while the inference profile ID `global.anthropic.claude-opus-5-6` does. In most AWS regions, a request that passes only the base ID fails with an HTTP 400 error.